**Q: Experienced dev, inherited an eval with one `cost` field: app tokens plus grader tokens at a blended price. It compares several Claude models. What would you change?**

Two things. First, drop the blended price. A row's cost is its recorded tokens priced at the rates of the model that row actually used, including cache rates, and never a flat assumed rate. The price of a cache read differs by model, so no single figure covers all your rows. Second, take the LLM judge (the model doing the grading) out of that field. Record it separately in `judge_model` and `judge_usage`. Folded into one total, the judge's spend can hide or dampen the differences between variants, which are what you are trying to compare.